**Will my old conversations disappear when Unified Claude turns on?**

*I have months of chats in Claude Desktop, plus some longer tasks, and I heard the two are being merged into one tab. I assume I need to save everything somewhere first?*

The switch doesn't take your history away. With Unified Claude in Claude Desktop on third-party platforms (3P), users keep their earlier chats and their earlier tasks. Unified Claude is the feature that brings quick chats and longer agentic tasks into a single **Claude** tab, and the sidebar lists your earlier chats and tasks together. Look for an older conversation of either kind in that one list.